The MCP server integration skill in the Plugin Developer Toolkit (plugin-dev) deals with integrating MCP servers into Claude Code plugins. It covers four types of MCP server: stdio, SSE, HTTP and WebSocket. This skill is one of 7 specialized skills in the toolkit, which also has skills on hooks, slash commands, agents, skill authoring, and plugin structure and settings.